To notice when a teammate has replaced a tunnel's secret, an operations analyst built a workaround: she keeps yesterday's secret in a file and compares it with today's, character by character.

The response she already receives offers something simpler to compare. The Claude Admin API's Reveal Tunnel Token endpoint, `POST /v1/organizations/tunnels/{tunnel_id}/reveal_token`, returns a `BetaOrganizationTunnelToken` object whose `id` field is a stable identifier for the current token value. It changes when the MCP tunnel's token is rotated. An example value is `ttkn_bb97000eaec162831399ca9b6684a4fdf5be49ace5683057b017aab5c87e19e0`.

She can record `id` in place of the `tunnel_token` string and check it on the next call. A different `id` signals a rotation. Note that this `id` identifies the token value, whereas `tunnel_id` in the path identifies the tunnel.

The endpoint is deprecated in favor of `/v1/tunnels` on the Claude API and will be removed after a migration window.